February 28, 2027 is the deadline after which static or long-lived API keys are no longer allowed and MFA must be phishing-resistant. Missing it switches off access until the new requirements are satisfied, and Anthropic's recommended preparation is to adopt Workload Identity Federation right away. Before that date, the controls an organization attests to are multi-factor authentication (MFA) and replacing API keys at least once every seven days. These rules apply to Defense Access, one of three tiers in the Cyber Verification Program (CVP) for Claude.